Claude Duet has a virtual machine with its own browser. According to Anthropic's changelog entry of October 21, 2026, which announced the app as a research preview, this means that the user's laptop or phone doesn't have to be on. Claude Duet is an app in which Claude acts as a proactive agent and keeps going after the user steps away.